**How the Claude API knows which skill to return**

To tell the Claude API which skill to fetch, a caller places the skill's unique identifier, a string, in the URL path. Code that handles these identifiers should not depend on a fixed pattern or character count, because both the format and the length of IDs may change over time. On the Get Skill endpoint this value is the single path parameter, `skill_id`, in `GET /v1/skills/{skill_id}`.